Every month, account manager Beatriz prepares an update for a client with three fitness clubs. The client asks two things: how each club did on Google, and which social posts worked best.

The Windsor.ai for Local Business plugin in the Claude marketplace has a report command for each question.

`/local-report` produces a location report for the last 30 days. It covers Google Business Profile views on Search and Maps, calls, direction requests, website clicks, top search keywords, new reviews and unanswered reviews per location.

`/social-report` produces an organic social report for the last 30 days across Instagram, Facebook Pages, LinkedIn Pages, Threads, TikTok and YouTube, with the best posts per platform.

Beatriz runs `/local-report` for the club-by-club Google figures and `/social-report` for the best posts on each platform.